**Q: Since the HIPAA configuration scrubs credentials from whatever Claude Code launches, I can assume a shell command can't push to GitHub or call our cloud provider. Correct?**

No. With the HIPAA configuration applied, Claude Code removes only the credentials it uses to reach Anthropic, such as `ANTHROPIC_API_KEY` and `ANTHROPIC_AUTH_TOKEN`, from the shell commands, hooks, and MCP servers it starts. Cloud provider credentials and GitHub credentials are left in place.

A command that pushes to GitHub or calls some other service therefore still succeeds, using that developer's access. The data it sends there isn't covered by your organization's Business Associate Agreement (BAA) with Anthropic. To limit which commands Claude runs, set permission rules in managed settings.